On a mobile team, running the tests takes several manual steps, and the tech lead rechecks the same things by hand on every change. She wonders what to fix so that an AI agent can be useful there. The technical prerequisite in Anthropic's "The path to an AI-native SDLC" (December 17, 2026) has three parts.

Tests and the build should run with one command, so that Claude can check its own work. Any code check that someone repeats by hand should become a verification skill. Claude should also be able to query at least one internal system through a tool the team designed, such as an MCP server, which gives it internal knowledge of the stack, company and domain. For this tech lead, that means collapsing the steps into one command, converting her repeated checks, and connecting one internal system.